**Parsing rules for a request hook**

A request hook, the `request` executable of Claude Code's self-hosted Agent Proxy, should parse the request as the proxy forwards it. Read the input as bytes, split lines at CRLF only, and split the request line at the ASCII space only. In Go, parse the query with `url.ParseQuery` and block the request, with exit code 2, if it returns an error.

```go
if _, err := url.ParseQuery(rawQuery); err != nil {
    os.Exit(2)
}
```